An engineering director is planning next year's roadmap and wants evidence before budgeting for an AI coding tool. Her two worries are projects that drag on for months and new hires who need weeks before they can contribute.

Anthropic's guide "Building effective AI agents" reports figures on both from Augment Code, a platform that uses Claude on Google Cloud's Vertex AI to help developers work through large, interdependent codebases. One enterprise customer finished a project in 2 weeks that its CTO had estimated would take 4-8 months. Developer onboarding sped up from weeks to 1-2 days.

When she quotes these numbers, she should note that the project result comes from a single customer and that the 4-8 month baseline was the CTO's estimate. The guide describes the platform's benefit as helping teams understand complex software systems faster.